`workspace_id` changes meaning in the Anthropic Terraform provider when `platform` is `bedrock`: it holds the Amazon Bedrock project ID. The value is either a `proj_...` ID or `default`. Because `default` is used when the argument is unset, adding or removing `workspace_id = "default"` changes nothing. The provider doesn't check that the named project exists.

```terraform
provider "anthropic" {
  platform       = "bedrock"
  aws_region     = "us-east-1"
  aws_account_id = "123456789012"
  workspace_id   = "proj_example"
}
```